After buying his first house, a schoolteacher has a folder holding the papers from the sale, the home loan, the insurance and the neighborhood association's rules. He wonders whether one tool could read documents of such different kinds.

Revalidata Contracts, a contract deadline reader in the Claude plugin marketplace, names seven document types in its listing: leases, mortgages, insurance policies, HOA documents, purchase agreements, construction contracts and loan modifications. By that description, his purchase agreement, mortgage, insurance policy and HOA (homeowners association) documents all fall within what it reads.

Should he later hire a builder for a renovation, rent out a room or have the terms of his loan changed, the construction contract, the lease and the loan modification are also on the list. From these documents, the listing says, Revalidata picks out deadlines and critical dates.